**macOS Session Join Pattern (Zoom plugin)**

The macOS Session Join Pattern is a Swift example in the video-sdk skill of the Zoom plugin, a Claude plugin for planning, building, and debugging Zoom integrations. The plugin lives at partner-built/zoom-plugin in the GitHub repository anthropics/knowledge-work-plugins. The example is one function, declared like this:

```swift
func joinSession(sessionName: String, userName: String) async throws
```

It takes two strings, a session name and a user name, and is marked both `async` and `throws`.